The owner of a six-person HVAC company finds a federal solicitation worth more than his whole last year of revenue. His crews are already booked, but he figures he can bid now and hire if he wins.

The gotchas file of the grant-rfp-writer skill, part of Anthropic's small-business plugin in the knowledge-work-plugins repository, lists this as a mistake: bidding because the dollar figure is attractive and worrying about staffing later. Its reasoning is that bad performance damages the past performance record, the asset that wins later work, and that for a small organization one bad record closes doors for years.

The skill handles this in its go/no-go, the decision on whether to bid, which it makes before any drafting. Delivery capacity is check 4 of that go/no-go and comes before fit and odds of winning. Whether the company can staff the job is settled before asking whether it would win.